`demand-intake` and `demand-draft` are the outbound demand-letter skills of `litigation-legal`, the Litigation Counsel Plugin in Anthropic's claude-for-legal repository. `demand-intake` gathers context adaptively: parties, facts, leverage and privilege filters. `demand-draft` first runs an FRE 408 / privilege gate, a check that precedes drafting, and then produces a `.docx` letter with `[CITE:___]` placeholders where legal authority is needed. It also writes a post-send checklist and offers to create a matter. The letter is a draft for attorney review.